The Schwab Advisor Services connector for Claude lists 24 tools, and every name begins with the prefix `schwab-as-`. Nine are get tools, such as `schwab-as-get-positions-detail`; fourteen are list tools, such as `schwab-as-list-accounts`; and the remaining one is `schwab-as-diagnostic-ping`. The connector as a whole provides read-only access to information available through Schwab Advisor Center.